# Briefing: what the Canopy build plan defers

Anthropic's repository anthropics/riv2025-long-horizon-coding-agent-demo was built for the AWS re:Invent 2025 demo and has since been archived. Its file `prompts/canopy/BUILD_PLAN.md` tells an autonomous coding agent how to build Canopy, a JIRA-like project management app, with pages that include sprint planning, a roadmap, a reports dashboard, project settings, global search, user profile settings and a keyboard shortcuts reference. Three of those pages carry items labeled as future work.

**Roadmap.** The plan asks for a timeline on which every epic is a horizontal bar stretching from start date to due date. Users shift the dates by dragging the bar and alter the duration by resizing it, at day, week, month or quarter zoom. Drawing dependency lines between epics is left as a future feature.

**Project settings.** These span general settings, issue types, workflow, labels, components and custom fields. Workflow means board columns, status mapping and transitions, that is, which status can go to which. The project key is fixed once the project exists, and removing a label or custom field triggers an impact warning. Custom issue types and workflow auto-assign rules are both marked as future.

**User profile.** Preferences cover theme (Light, Dark or System), the default project, whether the sidebar starts collapsed, whether issue detail opens as a panel or a modal, and date format. Data management lets a user export everything as a JSON backup, restore by importing a backup, or clear all data. Notifications are the preference marked as future.